An EFS verification link isn't something a platform creates or sends on Claude Platform for a customer it has already marked as eligible for Enterprise Frontier Safeguards (EFS). Anthropic accepts the platform's mark in place of its own verification. The Claude Console might display a link to the Verification Portal (https://portal.anthropic.com) when a user profile is added or marked, and the platform doesn't need that link for a marked customer either.